Priya, a backend developer, asked for fixes to three security findings and now wants to know which files to open. In the Claude Security plugin for Claude Code, the fix job puts its products in `<report dir>/patches/`. A unit is one selected finding, with an id such as `F1`. There are four kinds of file:

- `F<n>.patch`, the patch itself
- `F<n>.md`, a note for each unit
- `PATCHES.md`, a one-page index
- `patches.jsonl`, one machine-readable record per unit

The script `patch_artifacts.py` renders them from the working record, `patches.json`, and the raw diffs git wrote. The model narrates and decides while the script writes the files, so no diff byte or confidence claim is re-typed by a model. Priya can start with `PATCHES.md` for the overview and then read each note.